**Q: Examples of "important medical events" under the SAE definition?**

The NIH/FDA protocol template in Anthropic's clinical-trial-protocol skill (anthropics/healthcare repository) lists three in its example definition of a serious adverse event (SAE), Section 8.3.2. The first is allergic bronchospasm requiring intensive treatment in an emergency room or at home. The second is blood dyscrasias or convulsions that do not result in inpatient hospitalization. The third is the development of drug dependency or drug abuse. These illustrate events that may not be fatal, life-threatening or require hospitalization, yet may be considered serious when appropriate medical judgment finds they may jeopardize the participant and may require medical or surgical intervention to prevent a listed serious outcome.